`workspaces.type` of `"exclude"` makes a Claude API telemetry destination (beta) cover all of an organization's workspaces apart from those on its list. New workspaces deserve attention: one created afterwards is covered by the OpenTelemetry destination from the start and stays covered until someone puts it on the list. The response variant for this mode is `BetaTelemetryDestinationWorkspacesExclude`.